On a factory floor, Claude reads maintenance notes and marks the ones that signal an urgent fault. Two prompt versions each get 90 of 100 test notes right, yet technicians say one buries them in false alarms while the other misses real breakdowns.

A single accuracy figure counts both kinds of mistake the same way. When the eval set for a Claude app contains both positives (urgent notes) and negatives (routine notes), it should use confusion-matrix metrics rather than accuracy alone:

- **Precision:** of the notes Claude flagged, the share that were truly urgent.
- **Recall:** of the truly urgent notes, the share Claude flagged.
- **Specificity:** of the routine notes, the share Claude left unflagged.

The noisy prompt shows up with low precision, and the prompt that misses breakdowns shows up with low recall, so the team can pick between them knowingly.